`workspace_id` names the Amazon Bedrock project when the Anthropic Terraform provider runs with `platform = "bedrock"` for Claude Managed Agents on Amazon Bedrock. Its value is either `default` or an ID starting with `proj_`, and leaving it unset means `default`. The provider doesn't check whether the named project exists. It also creates neither IAM roles nor Amazon Bedrock projects.